**The Zoom Phone call handling endpoint family**

The call handling endpoint family of Zoom Phone has three members, according to the phone skill reference in the Zoom Plugin, a partner-built Claude plugin for Zoom integrations:

```
POST /phone/extension/{extensionId}/call_handling/settings/{settingType}
PATCH /phone/extension/{extensionId}/call_handling/settings/{settingType}
GET /phone/extension/{extensionId}/call_handling/settings
```

Every path includes an `{extensionId}` segment. `POST` and `PATCH` share one path that ends in `{settingType}`, while the `GET` path stops at `settings` and has no `{settingType}` segment.